**Q: I'm scripting our Claude Enterprise setup and assumed I could create a plugin marketplace and hook it up to our GitHub repo through the Plugins API. Which endpoint does that?**

None does. Creating a plugin marketplace (the place where Plugins live), connecting it to a Git repository and deleting it all happen in claude.ai. The Plugins API doesn't perform those actions, so that part of your setup has to be done in claude.ai.

What the API can do is report on marketplaces once they exist. `GET /v1/organizations/plugin_marketplaces` lists them, and each entry shows its `source` (for example `github`) and its `sync_status`. Your script can use that to confirm that a marketplace someone connected in claude.ai is present and to see how its latest synchronization went.